A moving company's developer keeps a local table of Claude plugins current by applying feed events one at a time. After a few months, the table holds more rows than the organization has plugins.

Events alone cannot keep such a table accurate. The Plugins API, offered to Claude Enterprise organizations only, does not report deletions: a deleted plugin is simply absent from the next list. The Compliance API Activity Feed fills only part of that gap, because no per-plugin event is emitted when a plugin is removed by a Git synchronization, by deleting its marketplace, or by deleting a member's account or the organization.

The remedy is a periodic full re-list. Call `GET /v1/organizations/plugins`, pass each `next_page` cursor as `page` until `next_page` is `null`, and drop local rows that were not returned. A short or empty page is not always the last one.